**A daily rollup of commits and issues from Claude**

To get a summary of yesterday's commits and open issues every day at 9:00 UTC, give a workflow read access to contents and issues, `id-token: write`, a `prompt`, and two listing tools. Look for the result in the run's log, since no comment is posted automatically. Including `workflow_dispatch` is optional and allows starting it by hand. The step uses the Claude Code GitHub Action under a cron `schedule`:

```yaml
name: Daily report
on:
  schedule:
    - cron: "0 9 * * *"
  workflow_dispatch:
jobs:
  report:
    runs-on: ubuntu-latest
    permissions:
      contents: read
      issues: read
      id-token: write
    steps:
      - uses: anthropics/claude-code-action@v1
        with:
          anthropic_api_key: ${{ secrets.ANTHROPIC_API_KEY }}
          prompt: "Generate a summary of yesterday's commits and open issues"
          claude_args: |
            --allowedTools "mcp__github__list_commits,mcp__github__list_issues"
```